A nightly job at a manufacturing company renames and retags a Workspace in one call. One morning the log shows HTTP 503, and Dmitri, who owns the job, starts writing code to work out which edits landed and undo them.

He should first read `error.details.error_code` in the response body. If it is `change_outcome_unknown`, the Claude API's Update Workspace endpoint (`POST /v1/organizations/workspaces/{workspace_id}`) is reporting that some of the request's changes may have been saved and others not. The remedy is to send the same request again, which finishes it. Changes that were already saved aren't repeated.

So the job needs no rollback logic for this code. It keeps the original path and body, and when it sees `change_outcome_unknown` with status 503, it resends them unchanged.